**So with EFS the data lands in our cloud account instead of Anthropic's. Can our engineers open it up and read it there?**

The first half is right; the second isn't. Customer-owned storage for Enterprise Frontier Safeguards (EFS, in beta) keeps your Sealed Safety Data in a bucket inside your organization's own cloud account. Sealed Safety Data consists of prompts, responses, and model reasoning, encrypted in Anthropic's format, and your team can't read it even though the bucket is yours.

EFS requires this bucket. Anthropic doesn't charge for EFS, but your cloud provider bills storage, reads, writes, and data egress as usual. On Amazon Bedrock and on Claude Models on Google Cloud (Google managed), EFS might not write Claude Opus 5.6 data to your bucket.